**Writing my own replay script: must Claude finish its answer before I know whether thinking blocks were dropped?**

No. On models with preserved thinking, such as Claude Sonnet 5.5 and Claude Fable 5.2, the Claude API verifies each replayed `thinking` block against the system prompt, tools and prior messages before it produces the first output token. A replay that exists only to test this check needs almost no output, so a tiny `max_tokens` loses nothing. The `drop_block_probe.py` script caps `max_tokens` at 16 by default for that reason. The small cap trims output only: each `/v1/messages` replay is still billed, and you estimate the cost from the request count and input size.